**Q: I'm curious about the student handouts. What sort of headings will my kids actually see on a science page produced with the `k12-lesson-plan-creation` skill?**

The skill calls for headings in plain inquiry language. Its science guidance, published in Anthropic's GitHub repository anthropics/k12-teacher-skills, gives two examples for student pages: "What do you notice?" and "Investigation". Claude is told to compose these headings itself, directly in the document's sections. That differs from content such as the anchoring phenomenon or the exit ticket prompt, which the science mapping assigns to named fields of `lesson.json` like `shared.anchor_task` and `shared.exit_ticket`.